# Briefing: Audio for a Headless Zoom Meeting Bot on Linux

**Subject.** The Meeting SDK Linux reference in the partner-built Zoom plugin (anthropics/knowledge-work-plugins) sets up audio for headless operation with PulseAudio, a Linux sound server. Three pieces are involved: a shell script, a small configuration file and a Docker Compose service.

**The script.** `setup-pulseaudio.sh` starts the PulseAudio daemon and uses `pactl` to load `module-null-sink` twice. The first load creates a virtual speaker named `virtual_speaker`, and the second creates a virtual microphone named `virtual_mic`.

```bash
pulseaudio --start --exit-idle-time=-1

pactl load-module module-null-sink sink_name=virtual_speaker sink_properties=device.description="Virtual_Speaker"

pactl load-module module-null-sink sink_name=virtual_mic sink_properties=device.description="Virtual_Microphone"

mkdir -p ~/.config
cat > ~/.config/zoomus.conf << EOF
[General]
system.audio.type=default
EOF
```

**The configuration file.** The last lines above produce `~/.config/zoomus.conf`, which has a single `[General]` section and the setting `system.audio.type=default`. Two places in the reference write this file: the script, and the Ubuntu Dockerfile, which does so with `echo` commands during the image build.

**The Compose service.** The reference's Docker Compose file defines one service, `meeting-bot`:

```yaml
version: '3.8'
services:
  meeting-bot:
    build: .
    environment:
      - PULSE_SERVER=unix:/run/user/1000/pulse/native
    volumes:
      - ./config.txt:/app/demo/bin/config.txt
      - /run/user/1000/pulse:/run/user/1000/pulse
    network_mode: host
```

The `PULSE_SERVER` variable names a path inside `/run/user/1000/pulse`, and the second volume mounts the host's directory of that name at the same path in the container. The first volume places the host's `./config.txt`, the app's settings file, at `/app/demo/bin/config.txt`. Networking is set to `host` mode.